The `core_metrics` object in a Claude Code Analytics API record carries productivity counts. `num_sessions` is the number of distinct sessions initiated by the actor (a user or API key). `lines_of_code.added` and `lines_of_code.removed` total the lines Claude Code added and removed across all files. `commits_by_claude_code` and `pull_requests_by_claude_code` count git commits and pull requests created through Claude Code's commit and PR functionality.

```json
"core_metrics": {
  "num_sessions": 5,
  "lines_of_code": {
    "added": 1543,
    "removed": 892
  },
  "commits_by_claude_code": 12,
  "pull_requests_by_claude_code": 2
}
```